For Claude to run shell commands in tasks on Windows, a Claude Desktop on third-party (3P) device needs the `.msix` package. Devices set up with the legacy `.exe` installer have no virtual machine, and what they can do depends on the version. From Claude Desktop 20.10192.0 their tasks run without shell commands and without creating Word, Excel, PowerPoint or PDF files, while earlier versions run no tasks at all. The fix is moving those devices to `.msix`.